**Q: I'm writing a small wrapper around the Compliance API call that fetches an artifact version's text, and I want to get the header handling right. Which headers does it define, and can I skip any of them?**

A: Two headers are defined for Download artifact content (`GET /v1/compliance/apps/artifacts/{artifact_version_id}/content`) in the Claude API's Compliance API. The first is `anthropic-version`, a string that is not marked optional, so have your wrapper send it on each request; Anthropic's curl example uses the value `2026-10-21`. The second is `x-api-key`, an optional string. That same curl example omits `x-api-key` and sends `Authorization: Bearer $ANTHROPIC_COMPLIANCE_API_KEY` for authentication.